# Troubleshooting `organization_id` errors on List Plugins

List Plugins (`GET /v1/organizations/plugins`) in the Claude API takes an optional `organization_id` query parameter. Its purpose is to let a `read:org_audit` or `read:compliance_org_data` key, created for all of a parent organization's linked organizations, read one child organization in place of the organization the key was created in.

**The response is a 400.** The value has the wrong form. Send the organization's UUID or its `org_`-prefixed ID; anything else is rejected.

**The response is a 404.** Work through three causes:

1. The organization named is not a child of the key's parent organization.
2. The Plugins API is not available in that organization. It exists for Claude Enterprise organizations alone, which excludes Claude Platform (Claude Console) organizations, and it is also unavailable where HIPAA readiness is enabled.
3. The key is not one of the parent-wide keys described above. Such a key may name only its own organization, and naming a different one gives a 404.

**The parameter was left out.** That is fine for a key that has its own organization. A key without one has to include `organization_id` on every request.

**The beta header is missing.** Its absence is not a fault. `anthropic-beta: ce-plugins-2026-09-01` is accepted and optional. What a request does need, if it omits that header, is `anthropic-version`, for example `anthropic-version: 2026-10-21`.